**Q: I use a fully custom `systemPrompt` in the Claude Agent SDK, so Claude Code's own commit and PR instructions are gone, right?**

No. Those built-in commit and pull request instructions are part of the Bash tool's description, not the `claude_code` preset, so they reach Claude even when you write the system prompt yourself.

There are two ways to keep them out:

- Set `includeGitInstructions` to `false` through the `settings` option.
- Set `CLAUDE_CODE_DISABLE_GIT_INSTRUCTIONS=1` through the `env` option. In TypeScript, spread `process.env` into `env`, since it replaces the inherited environment.

Either switch also turns off the git status snapshot. A session with a custom `systemPrompt` already starts without that snapshot, so for you the commit and pull request instructions are what changes.